The error "mime type 'application/msonenote' is not allowed" means Claude tried to open a OneNote notebook. On a work or school account a search can list the notebook, but its content can't be read, because the Microsoft 365 connector in Claude has no OneNote support. To get the notes into Claude, export the relevant sections or pages as PDF or Word files and keep them in the same library.